**Q: `brew upgrade --cask claude-code@latest` says `Error: Cask 'claude-code@latest' is not installed.` But I use Claude Code daily. What gives?**

Homebrew has two Claude Code casks, `claude-code` and `claude-code@latest`, and that error appears when you try to upgrade `claude-code@latest` while it isn't the one installed. Find out which cask is on your machine:

```bash
brew list --cask | grep claude-code
```

Upgrade whichever name the command prints. If it shows `claude-code`, you have the stable-channel cask, so run `brew upgrade --cask claude-code`. Empty output means neither cask is installed, so Homebrew has no Claude Code cask to upgrade on that machine.